`auto`, one of the tool permission policies in Claude Managed Agents (beta), gives the server three possible outcomes per call: allow, deny, or pause for approval. It suits long runs, where a person cannot approve every call. Two limits apply. It is not a human checkpoint, so a tool whose calls a person must review before they run needs `always_ask`. It also takes `user.message` text and the description in a `user.define_outcome` event as your instruction, and that includes end-user text you relay.